To see who attested to a control from current Security posture results in the Compliance API, `read:compliance_org_data` alone is not enough. The key must pair it with `read:compliance_user_data`, or hold `read:org_audit` instead. With those scopes, the attester's user ID is readable, including on attestations that predate your access. The endpoint does not return the value in every case. Where it does appear, it is in the response field named `attested_by`.